**I've heard coding agents run whatever they like once started. What stops Claude Code from editing files or firing off shell commands I never agreed to?**

Your approval does. Claude Code is permission-first by design: file edits, shell commands and external calls are gated by the user's approval.

How often you get asked depends on the permission mode, which you cycle with Shift+Tab. The default mode asks before risky edits or commands. Plan mode proposes and waits for approval before anything changes. In acceptEdits mode, file edits and common filesystem commands go through without asking, while other shell commands are still checked.

For shell commands, sandboxing at the operating-system level is also available. That OS-level sandboxing is optional.